**Q: I manage a mixed team and keep wondering how this works in practice. When an AI agent in Asana hits something that really needs a human call, what happens?**

The agent sends that decision to the person who owns it. Asana's Claude Marketplace listing describes this under the name human-agent handoffs, and the handoff runs in both directions. Agents do the work and pass along the decisions that need judgment. Going the other way, when a person finishes a step, an agent picks up the next one. The listing puts the second half this way: "When people finish a step, agents pick up the next one."